**`allowedEgressHosts`**

`allowedEgressHosts` is a Claude Desktop on third-party (3P) configuration key that lists the hosts that shell commands can reach in Code sessions, where Code is the embedded Claude Code interface. It doesn't block Web Fetch to hosts outside the list. The key has an earlier name, `coworkEgressAllowedHosts`, which is the one to use in two cases: on a Claude apps gateway, and on Claude Desktop versions before 19.28495.0. The limit reaches shell commands through a sandbox, and those commands run unsandboxed on Windows devices and on some other machines and configurations.